**Access-denied entries in CloudTrail after verifying a key**

*Slightly alarmed: I verified our AWS KMS key for Claude Platform, then opened CloudTrail and found four access-denied errors. Did I break the key policy?*

Four access-denied errors per check is normal behavior. On Claude Platform and Claude Enterprise, every check that Anthropic runs on a customer-managed encryption key (CMEK) adds four of them to CloudTrail, and they are expected. Checks happen when you verify the key, attach it to a workspace, or view it on claude.ai, so two such actions add eight entries. To confirm that yours are the expected ones, see whether they carry `Y21lay12YWxpZGF0aW9u` in `requestParameters.encryptionContext.associatedData`, `915198916910` in `userIdentity.accountId`, and your key's ARN in `resources.ARN`.